# Acceptance tests for a Claude API gateway

A gateway sits between an application and the Claude API. Preserved thinking makes its behaviour matter: a replayed `thinking` block is valid only while the conversation before it is unchanged, and any rewrite by the gateway is an edit that users can neither see nor repair.

Record traffic for these tests at the HTTP layer. Captures reconstructed from ORM or domain objects mask re-serialization, which is one of the changes that the check catches.

1. **Betas pass through.** Send `anthropic-beta: thinking-binding-controls-2026-08-01` and assert that the outbound value is identical.
2. **Binding options pass through.** Send `thinking.block_binding` with `prefix_mismatch_behavior: "drop_block"`. A gateway whose options schema refuses unknown keys fails here, because callers lose the ability to choose `"drop_block"`.
3. **Drops are reported.** Edit an earlier turn, replay it, and assert that the caller receives `input_transformations`, the response field that is the contract for dropped blocks. Do not assert on the diagnosis header. It is unpublished and best-effort, and a drop can occur without it.
4. **System messages stay put.** Place a `role: "system"` message mid-conversation and assert that its position is preserved. Hoisting it into the top-level `system` field invalidates every thinking block in the conversation.
5. **Tools survive being disabled.** Switch on the gateway's no-tools option and assert that `tools` is still present and that the body contains:

```json
{"tool_choice": {"type": "none"}}
```

Removing `tools` is never the way to turn tool use off.